Artifacts in the Claude app gained two additions on June 25, 2025. Anthropic introduced a dedicated space for viewing artifacts, the apps, tools and games that users create by talking with Claude. It also introduced the ability to embed AI capabilities directly into those creations. According to Anthropic, the second addition transforms artifacts into interactive, AI-powered apps.